**What to pass when drawing a pane in a test**

Lena, a student writing her first Claude Code mod, wants a test to draw her pane but is guessing which fields to hand over: a title, a size, perhaps a name.

The rule for `$.ui.mount` in the `claude-code/testing` kit is to pass what Claude Code itself would pass to the mod's `ui.render` hook. For a pane in a mod named `hello-tabs`, that means the plugin, the component, a request ID, the viewport, a `surface` naming the app, and `props`:

```typescript
const ui = await $.ui.mount({
  plugin: 'hello-tabs',
  component: 'Pane',
  requestId: 'hello-tabs',
  viewport: { columns: 100, rows: 30 },
  surface: 'terminal',
  props: {
    title: 'Hello tabs',
    isFocused: true,
    bodyColumns: 60,
    placement: 'inline',
    scroll: { offset: 0, bodyRows: 10 },
    view: {},
  },
})
```

These `props` are the ones for this pane. For another render site, meaning another place the mod draws, Lena sets `props` to what Claude Code would pass there. The type declarations list each site's props.